# Planning memo: forecasting spend after moving from Claude Opus 5 to Claude Opus 5.5

**Recommendation:** leave the saving out of the budget until we have tested the upgrade on our own tasks.

**The headline figure.** On Anthropic's SWE-bench Pro subset, Claude Opus 5.5 cost 78% less per solved task than Claude Opus 5. The scores were close: 92.8% for Opus 5.5 at its default effort of `medium`, 91.9% for Opus 5 at its default of `high`. Since the older model already solved most tasks, cheaper attempts account for that saving.

**Why it may not transfer.** The same upgrade saves 40% on typical workloads. The Sonnet family has a wider gap: Claude Sonnet 5 to Claude Sonnet 5.5 saves 87% per solved task on that subset and up to 30% for most work.

**Downside cases.** In Anthropic's coding benchmarks, upgrading within a family never reduced the number of tasks solved, and usually lowered cost per solved task. It raised that cost twice on SWE-bench Pro problems, while solving more: Claude Opus 5 compared with Claude Opus 4.8, and Claude Fable 5.2 at `high` compared with Claude Fable 5.1. Quality can also fall outside coding. On a research benchmark, Fable 5.2 scored below Fable 5.1 while costing less per task at each effort level.

**Work required before the switch.** We first check whether the new model carries data retention requirements, then complete its migration guide and audit our prompts against it. After that we sweep effort, the setting for how much the model thinks, calls tools and verifies itself. Last, we set its score and cost per completed task beside those of Claude Opus 5, and that comparison goes into the forecast.